Environment isolation for Claude's computer use tool involves two recommended precautions. The first is a dedicated virtual machine or container with minimal privileges, which helps prevent direct attacks on the system as well as accidents. The second is limiting internet access to an allowlist of domains, meaning only approved domains are reachable, which reduces exposure to malicious content while Claude controls the desktop.